**Telling chat projects from remote-session projects**

Some projects that the Claude Compliance API describes hold chats, and others hold remote sessions. The project's identifier isn't the way to tell them apart, because it is opaque and uses more than one prefix. The "Get project details" response (`GET /v1/compliance/apps/projects/{project_id}`) has a dedicated boolean for this: it is false for a project whose conversations are chats and true for one whose conversations are remote sessions. That field is `is_coordinated`.